**Do I need to extract the PDF's text myself first?**

*I want a summary of `report.pdf` from Claude in a Rust program. I was about to pull in a PDF parser and paste the text into the prompt. Is there a more direct end-to-end route?*

The Files API offers one: upload the PDF, then reference its ID in a message. With the Anthropic Rust SDK, and no beta header, the pattern is:

```rust
use anthropic::Upload;
use anthropic::types::messages::{ContentBlockParam, DocumentBlockParam};

let upload = Upload::from_path("report.pdf").await?.content_type("application/pdf");
let file = client.files().upload(upload).await?;

let question = MessageParam::user([
    DocumentBlockParam::from_file_id(&file.id).into(),
    ContentBlockParam::text("Summarize this report."),
]);
let params = MessageCreateParams::new("claude-opus-5-6", [question], 16000);
println!("{}", client.messages().create(params).await?.text());
```

The first pair of statements prepares and uploads the file. Next, `question` combines a document block built from `file.id` with your instruction. The last two lines send the request to `claude-opus-5-6` and print the reply text.